**Q: New to all this. Can someone give me a command I can paste into a terminal to see the repositories in a Claude Tag Bundle?**

This curl command calls Get Bundle Repositories, a beta endpoint of the Claude API:

```bash
curl https://api.anthropic.com/v1/organizations/claude_tag/bundles/$BUNDLE_ID/repositories \
    -H 'anthropic-version: 2026-10-21' \
    -H 'anthropic-beta: experimental-claude-tag-2026-10-21' \
    -H "Authorization: Bearer $ANTHROPIC_API_KEY"
```

Set two shell variables before running it. `BUNDLE_ID` holds the Bundle's identifier, which starts with `capp_`, and `ANTHROPIC_API_KEY` holds your API key. A successful call returns JSON naming the GitHub repositories with write access and those with read-only access. Repositories of a personal account are left out, as is access that Claude's GitHub App cannot currently use.